**Moving an agent from the browser to Slack, Teams, Discord, or WhatsApp**

A team that starts with an agent in a browser chat may later want it in Slack, Teams, Discord, or WhatsApp. One of Anthropic's example apps for Claude Managed Agents, a beta feature of Claude Platform, reaches those four destinations while keeping its handler the same. The change consists of replacing the adapter from Vercel's Chat SDK. That example is the Chat SDK quickstart, a research analyst app located at `managed-agents/chat-sdk` in `anthropics/claude-quickstarts` on GitHub.